**The leave-tracker scheduled agent**

leave-tracker is the scheduled agent of the `employment-legal` plugin in Anthropic's anthropics/claude-for-legal repository. The plugin separates interactive skills, which run when a user invokes them, from agents, which run on a schedule. By default leave-tracker runs weekly on Monday. It watches open leaves with hard legal deadlines: FMLA (Family and Medical Leave Act), state equivalents such as CA CFRA and NY PFL, USERRA, and ADA leave as accommodation. It fires decision-point alerts before deadlines are missed.